**I assume it's good practice to list, inside a Claude Code plugin command, which MCP tools it relies on. Is that so?**

It is. The tool-usage guide in the mcp-integration skill of Anthropic's plugin-dev toolkit recommends documenting MCP (Model Context Protocol) tool usage in the command itself. Its example is a section titled "MCP Tools Used" that names each tool with its purpose and notes a prerequisite, which here is being authenticated to Asana before running the command:

```markdown
## MCP Tools Used

This command uses the following Asana MCP tools:
- **asana_search_tasks**: Search for tasks matching criteria
- **asana_create_task**: Create new task with details
- **asana_update_task**: Update existing task properties

Ensure you're authenticated to Asana before running this command.
```